The customer-escalation skill in Anthropic's customer-support plugin sets out what to do when de-escalating a support issue that had been escalated earlier. It calls for four steps. Support notifies the team that the issue was escalated to, updates the ticket with the resolution, informs the customer of the resolution, and documents what was learned for future reference.